**Q: Our Claude API prompts get assembled from config files, database rows and helper functions scattered everywhere. Where would you begin if you wanted caching?**

With reading, before any edits. Trace the assembly path: find the places where `system`, `tools` and `messages` are constructed, and identify every input that flows into them, including whatever those helpers add.

Next, classify each input by how often it changes:

- never
- per session
- per turn
- per request (timestamps, UUIDs, random IDs)

Claude prompt caching is a prefix match, so any change invalidates what comes after it. The classification tells you where each input belongs: never-changing content early, per-session content next, per-turn content at the end, and per-request values eliminated or moved to the very end.